**Writing only the storage layer for Claude's memory**

Some developers want to decide where Claude's memory is kept, for instance in encrypted files or database rows, and leave the tool interface and the request loop to library code. Four Anthropic SDKs allow that split for the Claude API memory tool, and the entry point depends on the language:

* C#: subclass `BetaAbstractMemoryTool`
* Java: implement `BetaMemoryToolHandler`
* Python: subclass `BetaAbstractMemoryTool`
* TypeScript: use `betaMemoryTool`

Files on disk and cloud storage work as backends too. Each of these names is found in its SDK's beta namespace.